The Message Batches API is the part of the Claude API that processes large volumes of Messages requests asynchronously, and it bills all usage at 50 percent of the standard API prices. The discount covers input tokens and output tokens alike. Batch rates are expressed per MTok, an abbreviation for million tokens, so a rate written as $5 / MTok charges $5 for every million tokens.